Four of five checks passed for a recruiting firm's scheduling agent. The developer fixed a rule at the login server and wants to rerun only the failed check immediately, in the conversation that is still open.

Self-hosted Claude Managed Agents sets a stricter procedure for workload authorization grants (beta), which let the server get an OAuth access token for each agent. When any test of a grant fails, fix the cause, wait 5 minutes, and repeat every step in order in new sessions. Agents should rely on the grant only after that.

The full run covers a session with only the `wag` credential's vault, one with no vault, one with an unknown agent, one with a forbidden scope, and the log check. Servers reuse a session's token until it nears expiry, for an hour at most, so an existing session can miss the changed rule.